**The `request_counts` object**

`request_counts` is an object in the response of the Claude API's Retrieve a Message Batch endpoint, `GET /v1/messages/batches/{message_batch_id}`. It gives numeric counts for the batch under five keys: `canceled`, `errored`, `expired`, `processing` and `succeeded`. The example response shows these values:

```json
"request_counts": {
  "canceled": 10,
  "errored": 30,
  "expired": 10,
  "processing": 100,
  "succeeded": 50
}
```